**Handling plugins and remote sessions inside VS Code**

Install counts on plugin listings, and a trust warning shown when a plugin was being installed, appeared in VS Code with Claude Code 2.1.10 on January 17, 2026. Five days later, on January 22, 2026, version 2.1.16 brought native support for managing plugins there. That later release also served OAuth users who wanted to pick up a remote Claude session, since they could now browse and resume one from the Sessions dialog.